Tier-only add-ons in the math worksheets of Anthropic's `k12-lesson-differentiation` skill are tasks printed for a single tier, such as the Above tier's "Go further" extension. Each one gets its own headed section after the problems. The two closing parts do not vary by tier:

```markdown
## If you finish early
[`from_shared: anchor_activity` — identical block on all three tiers]

## Reflect
[`from_shared: reflect_prompt` — identical question on all three tiers]
```